A mislabeled element, absent data points, or a control with no effect can all appear in the first version of a figure Claude produces from a dataset. Catching them starts with picking three values in the figure and comparing each to the original file. Whatever looks wrong gets described to Claude with a request for a fix. Lesson 33 of Claude Academy's beta course AI Fluency for Scientists recommends this check.